**Worked example: version-specific Next.js documentation through Context7**

A developer has a project built on Next.js 15.1.8 and uses Claude Code with the Context7 plugin, a third-party plugin maintained by Upstash that fetches library documentation. The developer types:

> How do I set up authentication in Next.js 15?

This is one of the sample questions in the plugin's README, alongside requests for React Server Components examples and for the Prisma syntax for relations. The plugin works automatically when a user asks about libraries, so the question itself is enough.

**Finding the library.** Context7 refers to each library by a library ID, an identifier in a Context7-compatible format. The `resolve-library-id` tool searches for libraries and returns these identifiers together with the available versions. For Next.js the identifier is:

```
/vercel/next.js
```

**Choosing the version.** Documentation for a specific version is obtained by including that version in the library ID. The list of versions that `resolve-library-id` returns lets the developer pick the one matching the project. For version 15.1.8, the ID becomes:

```
/vercel/next.js/v15.1.8
```

**Fetching the documentation.** The plugin's other tool, `query-docs`, fetches documentation for a specific library and ranks it by relevance to the user's question. Here the library is Next.js and the question concerns authentication setup, so relevance to that topic determines the ranking.

Each tool has a distinct job in this example: `resolve-library-id` supplies the identifier and the versions on offer, and `query-docs` supplies the documentation.